A high school computer science teacher watched a new Claude model being shown off at its release and wants to run the same thing in front of her class. She remembers the result but has no idea what was typed to get it or how the environment was prepared.

The GitHub repository anthropics/claude-code-playground keeps that information in its `launch-demos/` directory. The directory holds demos shown at model launches, and each comes with the exact prompt and setup so that a reader can reproduce it. She can find the entry, recreate its setup and enter the prompt word for word.

A rehearsal before class is sensible. The repository, maintained by the Anthropic DevRel team, is not an official Anthropic product, and it provides entries as-is, with no support and no guarantee they still work.